**Code review agent template**

The code review agent is one of the templates in the library of the plugin-dev plugin's agent triggering guide (agent-development skill). It is meant for reviewing code for adherence to project guidelines and best practices, and its body has three scenarios:

```markdown
## When to invoke

- **User-requested review after a feature lands.** The user has implemented a feature and asks whether the result looks good. Review the recent diff and report findings.
- **Proactive review of newly-written code.** The assistant has just authored new code in response to a user request. Run a self-review before declaring the task done.
- **Pre-PR sanity check.** The user signals readiness to open a pull request. Review the full diff first.
```